**Q: Is there a setting on an MCP sampling request that tells the client to pull in context from my server, or from other servers, and add it to the prompt?**

That is `includeContext`, an optional parameter of the Model Context Protocol's `sampling/createMessage` request. It asks the client to attach context from one or more MCP servers, the caller included, to the prompt. It accepts `"none"`, `"thisServer"` or `"allServers"`, and the default is `"none"`. The client MAY ignore the request.

Be careful with the last two values: they are deprecated as of protocol version 2025-11-25 (SEP-2596). Servers SHOULD omit the field or use `"none"`, and SHOULD send the deprecated values only if the client declares `ClientCapabilities.sampling.context`. Sampling as a whole is deprecated as of 2026-07-28 (SEP-2577).